**Who Anthropic's PE Partner program is for**

Anthropic's PE Partner program is aimed at private equity (PE) firms that fit a two-part description. The firm is actively investing in AI-powered value creation, and it wants to empower its portfolio companies with Claude. Anthropic invites firms that match both parts to get in touch, and the place to do so is the contact-sales page at claude.com/contact-sales/pe-partner.